To find out whether an OAuth credential stored in a vault still authenticates against its MCP server, a developer can have the Claude API test it live. The request names the vault by its ID and the credential by its ID, and the API probes the MCP server that the credential is configured for. That check is the beta `mcp_oauth_validate` operation for Managed Agents vault credentials, sent as a POST with both IDs in the path:

```
POST /v1/vaults/{vault_id}/credentials/{credential_id}/mcp_oauth_validate
```